Mei, a systems administrator at a game studio, has set up Google account sign-in for Claude Desktop on 3P with Google Cloud's Agent Platform (formerly Vertex AI). She clicks **Test connection** and gets neither a pass nor a failure, only a result saying that the app doesn't test this credential kind.

That result is expected. With the **Vertex AI** provider selected, the button's behavior depends on **Credential kind**:

- **Cloud vendor profile** (a service-account key): it sends a short test request to a model from the **Model list** through the app's Claude Code runtime.
- Any other kind: it sends no test request to Google Cloud. If a credential helper fails, the result names the error. Otherwise it says that the app doesn't test this credential kind.

Mei uses **Interactive sign-in**, so she applies her changes, restarts, signs in and sends a message instead.